# How to hand a Deepgram transcript to Claude with the Anthropic Python SDK

This guide follows the last step of the Claude Cookbook notebook "Transcribe an audio file with Deepgram & use Anthropic to prepare interview questions!", published April 10, 2024. Deepgram is the transcription service that turns the audio into text, and earlier cells save its output as `transcript.json`. The last step reads the transcript from that JSON file, passes it to Claude, and prints interview questions based on the original recording.

**1. Extract the plain text.** Deepgram's JSON holds much more than the spoken words, so a small function loads it with `json.load` and returns one nested value.

```python
import json
import anthropic

transcription_file = "transcript.json"

def get_transcript(transcription_file):
    with open(transcription_file) as file:
        data = json.load(file)
        result = data["results"]["channels"][0]["alternatives"][0]["transcript"]
        return result

message_text = get_transcript(transcription_file)
```

**2. Create the Claude API client.** Pass your key as `api_key`. If you leave the argument out, the client defaults to `os.environ.get("ANTHROPIC_API_KEY")`.

```python
client = anthropic.Anthropic(api_key="your Claude API key")
```

**3. Wrap the transcript as a message.** The entire transcript becomes the content of one message with the role `user`.

```python
formatted_messages = [{"role": "user", "content": message_text}]
```

Nothing is added to that message to explain the job. The instructions for writing interview questions belong in the separate `system` parameter of the `client.messages.create` call, and `formatted_messages` is passed to the same call as `messages`.

Before you start, the `anthropic` package needs to be installed. The notebook does this in its dependencies cell with `%pip install anthropic`.